**A teammate says our hillclimb report contradicts itself: the error ranges for baseline and v2 overlap, but the paired result is clearly above zero. Which do we trust?**

Both numbers can be correct at once, and the paired one is the more powerful test of the difference. In the hillclimb state schema (v2), a `SplitScore` holds a score with its own unpaired interval (`ci_lo`, `ci_hi`). A `PairedDelta` instead subtracts the reference's mean from the variant's mean on each shared case and puts an interval over those deltas, so between-case variance cancels.

Picture an eval mixing very easy and very hard prompts. Scores spread widely for both variants, which widens their separate intervals. If v2 gains a little on nearly every prompt, the per-case deltas sit close together above zero. Overlapping `SplitScore` intervals therefore don't prove equal performance.